Kofi wrote an alert that fires whenever his trace export from the Claude API shows an error message. The collector had a short outage last week and recovered, yet the alert still fires.

The cause is how a Claude API telemetry destination (a registered OpenTelemetry endpoint) keeps its delivery record. In `delivery_health.traces`, the fields `last_error` and `last_error_at` always change as a pair, and a successful delivery afterwards leaves both in place. A non-null `last_error` proves only that a delivery failed at some point.

The alert should compare timestamps. When `last_success_at` is later than `last_error_at`, a delivery has gone through since that failure, as here:

```json
{
  "last_error": "timeout",
  "last_error_at": "2026-11-02T09:14:00.000Z",
  "last_success_at": "2026-11-02T09:20:00.000Z"
}
```

Kofi's comparison also has to handle nulls, since `last_success_at` is null until the first success.